The up-front agreements of a measured latency search, the staged eval comparison of latency changes to a Claude API workload, extend past its five decision rules. Those rules cover the wait and percentile, the quality bar, the cost limit per task, what counts as a difference in seconds, and how ties are broken. Three more items are settled with them: whether tasks are set aside for the final re-run, the total concurrency, and what happens if the baseline fails the quality bar.